Planning for Enterprise Frontier Safeguards (EFS, beta) on Claude Platform on AWS belongs ahead of the first setup step, since certain choices are final. Attaching a customer-managed key, which is your own encryption key, is permanent. The **AWS region** of the workspace is also fixed once set. Decide whether to attach a key and which region the workspace uses before you begin.